`condition` narrows a Workload Identity Federation rule for the Claude API when `subject_prefix` alone would be too broad. That happens when a pod or container name sits earlier in an Idira Secure Workload Access SPIFFE ID instead of at its end. Place the `*` in `subject_prefix` where the name appears, and have the `condition` check the remainder of the ID, because a prefix ending in `*` grants access to all workloads whose IDs start with it.